**`addUserMessage`, `addMessage`, and `Message.toParam()` in the Claude API Java SDK v3**

`addUserMessage`, `addAssistantMessage`, and `addSystemMessage` behave in Java SDK v3 (API version `2026-10-21`) as they did in v2 when the argument is a `String`. `addMessage` is also unchanged for a `Message` or a `MessageParam` argument, and so is `Message.toParam()`. Although `MessageParam` became a union of per-role classes in v3, the SDK sends the same message JSON, with one exception: a beta system message now places `role` ahead of `content`.